**Q: Descrybe case search in Claude is exact-phrase only, right?**

No, exact wording is one of two ways to search. The Descrybe Connector, which is part of the Descrybe Legal Engine plugin in the Claude marketplace, can search cases by legal concept or by exact wording. Its tools include `search_cases_by_concept` and `search_case_text`. A researcher who has a legal idea in mind but no particular phrase can look for cases by concept, while someone who remembers specific words can look for that wording. Both kinds of search belong to the connector's set of tools for working with U.S. primary law.